**Q: How do I hook up recording events in the Zoom Meeting SDK for Windows so recording starts once the host says yes?**

Pass a callback to your listener, then register the listener on the recording controller. The Windows local recording example in the partner-built Zoom plugin (anthropics/knowledge-work-plugins) defines `MeetingRecordingCtrlEventListener`, a class that receives recording events. It constructs the listener with a lambda that runs when recording privilege is granted and calls `attemptToStartRecording()`, the example's function for starting a recording.

```cpp
g_recordListener = new MeetingRecordingCtrlEventListener(
    []() {
        // Called when recording privilege is granted
        attemptToStartRecording();
    }
);

SDKError err = g_recordController->SetEvent(g_recordListener);
if (err != SDKERR_SUCCESS) {
    std::cerr << "Failed to set recording listener: " << err << std::endl;
}
```

Here `g_recordController` is the `IMeetingRecordingController`. `SetEvent` returns an `SDKError`, and the example logs an error for any value other than `SDKERR_SUCCESS`.